A senior scientist validates every study summary before it circulates in his department. He rejects any write-up whose numbers he cannot trace to an original record, and he used to hunt down each entry ID himself.

With the Benchling connector set up in Claude, one phrase takes care of this. When a user asks Claude to "link all my notebook entries," Claude queries Benchling's database and retrieves the actual entry IDs with clickable links. That maintains full traceability back to raw experimental data, which is essential for regulatory compliance and internal validation.

He asks his team to connect Benchling from Customize → Connectors and to end each comparison request with a line such as "Link all my notebook entries and sources." In an example comparison of ST042 and ST043, Claude listed entries such as EXP25000831, the primary study report.